Rules disputes at a board-game café are settled by a Claude-based referee that reads publisher errata pages and calls the café's `shelf_inventory` function. The developer tacks a reminder, "cite the rule number," after each function result. Some requests now fail with a 400 `invalid_request_error`:

```text
`web_fetch` tool use with id `srvtoolu_01HxbWnMRmbWyMfUtJKC45rA` was found without a corresponding `web_fetch_tool_result` block
```

The reminder is the cause. When Claude calls the server tool `web_fetch` and a client tool together, the Claude API defers the fetch until the client results come back. Any block placed after the `tool_result` blocks, text included, tells the API that the assistant turn is over. The fetch that Claude called directly is then left unresolved.

The follow-up user message should contain `tool_result` blocks and nothing else. The reminder can go in a separate user message once the turn completes.